**Q: Claude Tag admin console: what's on a scope's page? I can't find the same options on every page.**

The pages differ by level, which explains the missing options. Claude Tag, Claude in your team's Slack on Team and Enterprise plans, has three kinds of scope: the organization-wide Slack page, workspaces and channels. Each scope's page has a General tab, holding the enable switch and the instructions, and an Advanced tab. The General tab of a workspace or channel adds `Model`, the model new sessions start on. Only a channel's General tab holds `How Claude participates`, which controls whether Claude Tag responds automatically or only when mentioned. On the Team plan you usually see a single `Enable Claude Tag in Slack` switch on the Slack page, with no per-scope switches.